An organization that already holds an Anthropic commitment and wants observability for its AI agents can apply the commitment to a Datadog product offered through the Claude Marketplace. The product is Datadog Agent Observability. Applying a commitment depends on having an existing one with Anthropic, while the Claude Marketplace is the channel through which the product is made available for purchase.